# A prefilled exchange with Claude, turn by turn

Prefilling means that the developer, not Claude, writes the first part of the `Assistant` turn. It addresses responses that begin with a friendly preamble before the requested content: the prefill bypasses that preamble and enforces the structure. Check the model first, because Claude 4.6 and later models and Claude Mythos Preview do not support prefilling. Code for those models controls format through structured outputs, on models that support it, or through system prompt instructions.

The trace below follows Anthropic's sales report example, for a model that supports prefilling.

**User turn.** The prompt asks for today's sales report and supplies the entire template, from `<report>` to `</report>`. Its first metric line reads `<metric name="total_revenue">$0.00</metric>`.

**Assistant turn, written by the developer.** The prefill copies the template's first lines and stops partway through a tag:

```xml
<report>
    <summary>
        <metric name=
```

**Assistant turn, continued by Claude.** The response resumes at the point where the prefill broke off:

```xml
"total_revenue">$842,567.00</metric>
        <metric name="units_sold">15,238</metric>
        <metric name="avg_order_value">$55.29</metric>
    </summary>
```

It goes on through products, regions and action items and ends at `</report>`. The prefilled opening is not repeated, so the complete document is the prefill followed by the continuation.

The values show a second mechanism at work, one that comes from the template rather than the prefill. Placeholders demonstrate each field's format: `$0.00` was filled as `$842,567.00`, `0` as `15,238`, and the growth placeholder `0.0%` as `12.8%` or `-2.1%`.